An organization reading Access Transparency events in the Compliance API Activity Feed learns which Anthropic team accessed its content and why, but not which person. On an `anthropic_access` activity, the team, for example `Safeguards`, appears in `accessor_department`. The reason, for example `safety_review`, is an enum value in `reason_code`. Employee identity is withheld, and the constant object `{ "type": "anthropic_actor", "email_address": null }` fills the `actor` field on every event.